**Add it** puts your current address on the IP allowlist (beta) when you are a locked-out admin or owner (owner or primary owner in Claude Enterprise). Reaching it from an unlisted network requires that the checkbox allowing access to the settings page from any IP address is selected. Click **Open IP allowlist**, or go to Security in the Claude Console or Organization and access in claude.ai. Click **Add it**, or turn the allowlist off instead, then **Save** and confirm. Access can take up to 15 minutes to return.